Checking how long a document is, or copying it, became possible from above the message composer in Cowork on 2026-07-14: Claude Desktop v1.21459.0 put a live word count and a copy button on each document bar. That release also stopped sending Markdown files that Claude delivers to a plain-text preview and opened them in the document editor.